**Claude Sonnet 5: two message types to omit from a retry**

Claude Sonnet 5 doesn't support `system` messages inside `messages`, and it lacks per-message effort. When your own code retries a refused Claude API request on this model and the conversation contains either kind of message, leave those messages out of the retry. Send no credit token, the token that redeems fallback credit. The omitted `system` messages should stay in your conversation history.